A service that lets its users switch among several Claude models has to know which of them can summarize a conversation on request, since that feature, on-demand compaction (in beta on the Claude API), works only on a model that supports it. The answer can be looked up in code. Query the Models API while including the beta header `compact-2026-09-04`, and read the entry for the chosen model. The relevant field is `Capabilities.Compaction` for C# and Go developers and `capabilities.compaction` otherwise.